In Sydney, a surf forecasting company schedules its Claude Code report for 8 a.m. and builds the query date from the server's local clock minus one day. The totals look thin, and they grow when the report is rerun at lunchtime.

The cause is the time zone. Every date in the Claude Code Analytics API is in UTC. The required `starting_at` parameter is a YYYY-MM-DD string that represents UTC midnight of that day, and the response covers that single day only. At 8 a.m. in Sydney, the date that is locally "yesterday" is still in progress in UTC.

Compute the date in UTC, as in this Python code:

```python
from datetime import datetime, timedelta, timezone

day = datetime.now(timezone.utc).date() - timedelta(days=1)
starting_at = day.strftime("%Y-%m-%d")
```

Each record's `date` is a UTC timestamp too, for example `2025-09-08T00:00:00Z`. Responses also leave out data newer than 1 hour, so avoid running just after UTC midnight.